The Claude Academy connector, which links Claude to Anthropic's free learning site, works without an account or sign-in. It doesn't know who the user is and doesn't see the conversation. What it receives is the search words, filters, or page path that Claude sends. Separately, the interactive card that displays an item requests the pages, images, and exercise code it needs.